`com.anthropic.models.messages` is the package that holds `Message`, `MessageCreateParams` and `Model` in the Anthropic Java SDK. The client types live in two other packages: `AnthropicClient` in `com.anthropic.client` and `AnthropicOkHttpClient` in `com.anthropic.client.okhttp`. These five imports cover creating a client and sending a basic message to the Claude API.

```java
import com.anthropic.client.AnthropicClient;
import com.anthropic.client.okhttp.AnthropicOkHttpClient;
import com.anthropic.models.messages.Message;
import com.anthropic.models.messages.MessageCreateParams;
import com.anthropic.models.messages.Model;
```